A QA lead wants an automatic check in Claude Code that confirms something about the repository itself, for example that each new module has a matching test file. Her grep-based script breaks on every naming exception, and the answer depends on looking at the files.

An agent hook fits. In Claude Code's hook configuration, a handler with `type: "agent"` spawns a subagent that can use tools like Read, Grep and Glob to verify conditions before returning a decision. That sets it apart from a prompt hook (`type: "prompt"`), which sends a prompt to a Claude model for single-turn evaluation.

She adds the handler as an object in the inner `hooks` array, under the event and matcher group where the check belongs. One warning applies: agent hooks are experimental and may change, so she should expect to revisit this configuration.